After a Claude artifact changes folders, some people may hold a different individually shared access level through the artifact's folder and the folders around it. Anthropic's Compliance API endpoint `GET /v1/compliance/activities` counts them on the `claude_artifact_moved` activity: people whose level went up appear in `member_raised_count`, and people whose level went down in `member_lowered_count`. If the numbers could not be worked out, none of the four member counts (gained, lost, raised, lowered) is present on the activity.